An administrator who wants all Claude Code users in an organization to have the same remote MCP servers can supply them centrally while leaving each person's self-added servers in place. People may switch a supplied server off, though editing and removing it are not available to them. The managed settings key for this is `managedMcpServers`, and it needs Claude Code v2.1.259 or later.